**Design note: what persists in a Managed Agents coding assistant**

This note describes an assistant built on Claude Managed Agents through the Claude API. It uses a memory store, a beta feature for persistent agent memory, to keep project conventions and prior mistakes from one session to another. The note records what remains stored and which data-handling status applies.

**Two things outlive a session.** The first is the memory store's content, which exists so that a later session need not start from nothing. The second is the transcript. Sessions are stateful resources, and a transcript stays in place until the team deletes it. Any cleanup routine should treat transcript deletion as an explicit step.

**Zero data retention (ZDR).** Memory stores do not qualify for ZDR. The single carve-out is self-hosted Managed Agents under Legacy ZDR. This assistant is not self-hosted, so the general status of "not eligible" describes it.

**HIPAA.** Memory stores are also ineligible for HIPAA, a status they share with every Managed Agents sub-feature. A version of the assistant without memory would have the same HIPAA status.

**Scope.** The applicable endpoints for this data-handling status are `/v1/agents`, `/v1/sessions`, and `/v1/environments`. For all three, the summary is the same: no HIPAA eligibility, and no ZDR eligibility apart from self-hosted Managed Agents under Legacy ZDR.